The `/demand-draft` skill in the litigation-legal plugin of Anthropic's claude-for-legal repository has a drafting rule titled "Specificity over adjectives." It prefers a dated statement of what the recipient did, illustrated as "On March 14, 2026, you sent X", to a characterization such as "You repeatedly and improperly sent X." The skill's reasoning is that adjectives in a demand letter signal that the underlying facts are thin.